Every Monday, a developer at a bicycle-parts distributor pastes manufacturers' current installation guides into an agent's prompt by hand. The agent, which answers mechanics' questions, runs on a self-hosted Claude Managed Agents server.

Reading current documentation is one of the cases that the web tools, `web_search` and `web_fetch`, are meant for. They also suit agents that research a topic, and agents moved over from the hosted service that should keep their web access. Both tools are off by default on a self-hosted server and run through the inference provider, so the developer has to turn them on in the settings file.

One condition points to a different choice. With the web tools, queries and URLs can carry session text to the provider's search service and to the sites read. When search queries and URLs must stay under the operator's control, agents should get web access through the operator's own MCP server instead.